The Ableton Knowledge plugin, listed in the Claude marketplace, has Claude answer questions about Ableton products by searching four kinds of material: product manuals, official release notes, knowledge base articles and video tutorial transcripts. Its listing attaches a warning to those answers: "Results may be incomplete, outdated, or incorrect. Always verify important information against official documentation."